A legal team that wants to review many documents in a virtual data room as a batch, using an agent deployed through `POST /v1/agents`, can start from a template that Anthropic publishes in the anthropics/claude-for-legal GitHub repository. The template is built from the same source as the `corporate-legal` plugin but is packaged as a Claude Managed Agent cookbook instead of a Claude Code plugin. Its name is `diligence-grid`, and its README is titled "Diligence Grid — managed-agent template".